**Shared rules for the browser and computer toolset entries**

Developers who already declare Claude's computer use toolset will meet familiar rules when adding a browser. The two are client toolsets, meaning Anthropic defines the tools and your application executes the calls, and the field rules they share are the general client toolset rules. What differs for the browser is its defaults, such as which members start disabled. The fields concerned are `configs`, `cache_control` and `allowed_callers`, which are accepted next to `type` on the Claude API's `browser_toolset_20260801` entry.